**Eval**

An eval is a test with real inputs and a way to grade what comes back. On Claude Platform, it tells a developer when to move up from a simpler build to a bigger one. To evaluate a single Messages API request that replies to support tickets:

1. Run it on real tickets from last month.
2. Grade each reply against the written definition of a good reply.
3. Read the replies that missed, and look at which kinds of tickets they answered.